The `"off"` value of `desktopMcpServersListScope` makes Claude Desktop (v6.28899.2 or later) check user-added MCP servers against the denylist only, in local Code tab sessions. Set it in server-managed settings or in an MDM or OS-level policy. A managed settings file is suitable only on a device that has no MDM or OS-level policy and no Claude Code value in the HKCU registry. Set anywhere else, or with `managedSourcesBehavior` set to `"merge"` in any managed source, `"off"` can be read as `"all"`.